**Messaging between subagents in Claude Code**

Claude Code's isolated workers can send messages to one another in addition to reporting a summary back to the conversation that spawned them. The ability comes with a condition tied to how the workers were created. It applies to subagents that Claude named when it spawned them, so the naming happens at spawn time.